**Checking signature, issuer, audience and lifetime of an MCP access token in TypeScript**

Four properties of a JWT access token need checking before a Model Context Protocol (MCP) server trusts it: who signed it, who issued it, who it is for, and whether it is still within its lifetime. The TypeScript authorization example (protocol version 2026-07-28) hands all four to the `jose` library. It reads `jwks_uri` from the authorization server metadata, passes that URL to `createRemoteJWKSet`, and gives the resulting key set to `jwtVerify`:

```typescript
import { createRemoteJWKSet, jwtVerify } from "jose";

const jwks = createRemoteJWKSet(new URL(String(oauthMetadata.jwks_uri)));
await jwtVerify(token, jwks, { algorithms: ["RS256"], issuer: ISSUER, audience: MCP_SERVER_URL.href, requiredClaims: ["exp"], clockTolerance: 30 });
```